On call overnight, Dmitri notices that a few of Anthropic's notifications never reached his team's Vercel endpoint. The team runs the Vercel self-hosted sandbox demo from Anthropic's claude-quickstarts repository, and he worries that the sessions behind those lost notifications are stranded for good.

They are not tied to any particular delivery. In this demo the `session.status_run_started` webhook is only a wake-up signal. Sessions wait in the self-hosted environment's work queue, and every delivery makes the function in `api/webhook.ts` drain what is queued, polling and acking until the queue is empty (25 items at most). One delivery that arrives therefore recovers those that were missed.

Dmitri's second worry is a malformed entry sitting at the front of the queue. The function logs a bad work item and skips it, so that item cannot wedge the sessions queued behind it.